`gpt-tokenizer` produces token estimates that are wrong for Claude, and the same is true of `tiktoken` and any similar tokenizer. The warning covers the whole group, so swapping one of these packages for another does not fix the number. For `tiktoken`, OpenAI's tokenizer, the error is an undercount of about 15-20% on typical text and much more on code or non-English input. The accurate alternative is the Claude API's `count_tokens` endpoint, `POST /v1/messages/count_tokens`, called with the model ID used for inference.